`INC-2031.md` is a test fixture in the On-Call Kit, the GitHub repository anthropics/oncall-kit. It sits in the directory `test-fixtures/corpus/threads/`, which holds fictional incident threads. The file is written as a chat thread between Jordan Lee and Priya Shah, and its heading marks it as invented:

```
# INC-2031 — 2026-06-28 (FICTIONAL — test fixture)
```

Both participants and the CI incident they discuss are made up, so the thread records no real event.